**Making Claude API tool calls conform to their schema**

An invalid tool call, such as one missing a required parameter, doesn't fit the JSON Schema that the developer declared in the tool's `input_schema`. The Claude API has a setting under which every completed call conforms to that schema. It is placed inside the individual tool definition. In Python, with `weather_tool` as a tool definition dictionary, the line below enables it. The feature is called strict tool use.

```python
weather_tool["strict"] = True
```